A `usage.output_tokens` count that is higher than the token limit set in a beta Claude Messages API request can occur when the request uses server tools. With server tools, one request to `POST /v1/messages` can lead to several calls to the requested model. The parameter that sets the limit, `max_tokens`, bounds each individual model call, so it does not bound the output token total of such a request.